**`reload failed, the previous version stays loaded`**

`reload failed, the previous version stays loaded: <reason>` is the Claude Code line saying that a change to a mod didn't load and that the mod keeps running its last working version. That fallback has a limit. The next time Claude Code reloads all plugins, such as when you run `/reload-plugins`, the last working version unloads if your change still fails to load. Fix what the reason names and save the change.